# Choosing between `/btw`, a subagent and a fork in Claude Code

Claude Code offers three ways to handle a tangent. They differ in where they start and in whether they have tools.

| Option | What it starts from | Tools |
| :- | :- | :- |
| `/btw` side question | Your full conversation, or the subagent transcript you have open | None |
| Subagent | The prompt it receives | Yes |
| Fork (a forked subagent started with `f` from the `/btw` overlay) | A copy of the conversation | Full access |

**Pick `/btw` when Claude already knows the answer.** It can use your messages, Claude's replies and the tool results collected so far, which covers previously read code and earlier decisions. It cannot go beyond that context. Cost favors it too: while the conversation's prompt cache is warm, a question in the terminal overlay about the main conversation costs little more than the answer itself.

**Pick a subagent when something new has to be found out.** Searching code that the session hasn't touched needs tools, and `/btw` has none.

**Fork when a side question turns into real work.** The `/btw` overlay gives one response and has no follow-up turns. If you only want to keep talking, ask another `/btw` question. If the next step needs tools, press `f` once the answer has appeared. Claude Code starts a background subagent that inherits the parent conversation together with this question and answer. You remain in your current session, and the fork is listed in the panel below your prompt. The `f` key is available in local sessions only.